**New here. I shrink my chat history in Python and want Claude's token allowance to carry on. What do I actually put in the request?**

Keep your own tally of tokens spent before the compaction and subtract it from `total` to get `remaining`. In Python, for the beta task budgets feature of the Claude API:

```python
# Tokens spent before compaction, tracked client-side
tokens_spent_so_far = 45000

output_config = {
    "effort": "high",
    "task_budget": {
        "type": "tokens",
        "total": 128000,
        "remaining": 128000 - tokens_spent_so_far,
    },
}
```

Here `remaining` comes to 83,000. Pass this `output_config` to `client.beta.messages.stream` with a supported model such as `claude-opus-5-6` and `betas=["task-budgets-2026-03-13"]`. The tally covers only messages you removed, excludes anything still being sent, and changes only when you replace the history again.